`.body(...)` on `UnwrapWebhookParams.builder()` supplies the webhook payload to `client.beta().webhooks().unwrap`, the Anthropic Java SDK's beta method that checks the signature and timestamp of a Claude Managed Agents webhook and parses its event. The value must be the request body as it was received. A re-serialized version of the payload is the wrong input.

```java
var webhookEvent = client.beta().webhooks().unwrap(UnwrapWebhookParams.builder()
    .body(rawBody) // the request body as received, not re-serialized
    .headers(Headers.builder().putAll(requestHeaders).build())
    .build());
```